**We have a lot of agents and I only want to glance at twenty. I remember `--limit` being the way to do that. Right?**

That flag does a different job. List endpoints in the Anthropic CLI (`ant`) auto-paginate, meaning `ant` fetches further pages for you, and `--limit` only sets the server page size. The cap on the total number of results is the global `--max-items` flag:

```sh
ant beta:agents list --max-items 20 --format json
```

Keep the `--format json` when you run this by hand. At a terminal with no `--format`, a list command opens the interactive `explore` view, which ignores `--max-items` on lists. In a script, read the list as `--format jsonl`. Use `--limit` when you care about how big each page is, and `--max-items` when you care about how many results you end up with.